The CKEditor plugin for Claude is described in its marketplace listing as encoding CKEditor's official best practices. The listing also says that it guards against common pitfalls of integrating the CKEditor 5 rich-text editor, and it gives four examples: mismatched package versions, deprecated import patterns, duplicate imports, and SSR (server-side rendering) hydration errors.